**Q: Okay, so skill-creator's analyzer gets a transcript from the winning run and another from the losing run. What does it do with them? Just skim for errors?**

Errors are one of four things it checks. The Post-hoc Analyzer, the agent in Anthropic's skill-creator plugin (`anthropics/claude-plugins-official`) that explains a blind comparison's outcome, reads the winner's execution transcript and the loser's execution transcript in step 3 and compares their execution patterns.

It asks how closely each run followed its skill's instructions, and which tools were used differently between the two runs. It looks for the points where the loser diverged from optimal behavior. It also checks whether either run encountered errors or made recovery attempts, a question that applies to the winner as well as the loser.